Nothing in the source code of a used-car valuation app sets `temperature`, yet its first calls to Claude Opus 5.6 fail with a 400 error. The app reaches Claude through an orchestration framework that builds each request according to the model name.

The framework is the likely place to look. A framework or gateway that adapts requests by model ID has to recognize `claude-opus-5-6`. A release that doesn't might reject the ID outright, or it might send settings that Claude Opus 5.6 rejects. Such settings include the sampling parameters `temperature`, `top_p`, and `top_k`, a `thinking` type other than `"adaptive"`, and a `tool_choice` type other than `auto` or `none`.

The developer should check that the installed release of the framework recognizes `claude-opus-5-6`. The same check applies to any gateway between the app and Claude that adjusts requests per model.